PR Steward, an agent for open GitHub pull requests, acts through a GitHub App. In an Anthropic-hosted environment, that app has read and write permissions on contents, pull requests, and issues. An organization's installation of the app can add read on checks and statuses and write on Actions. On github.com, the installation can also grant write on workflows, and with that permission PR Steward can push changes to workflow files.